Demand patterns across an event's sessions can be spotted from attendance and interest data, and scheduling conflicts can arise between speakers or between sessions. For events that run on RainFocus, an event marketing and management platform, Claude can check that data and identify those conflicts through the RainFocus connector, according to the connector's listing in the Claude marketplace.